Windsor.ai for YouTube & Video, a plugin for Claude made by Windsor.ai, breaks a YouTube channel's audience down along five dimensions: age, gender, country, device and subscribed status. It also shows the channel's traffic sources, together with the YouTube search terms that lie behind those sources.